**128x128 and 480x480 for Slack animations**

A size of 128x128 is the recommended one for an animated Slack emoji, while 480x480 is the size for a GIF used in a message. The larger message format is therefore 480 on each side, against 128 on each side for the emoji format. These two figures come from slack-gif-creator, a skill that Anthropic publishes in its anthropics/skills GitHub repository to help Claude produce GIFs optimized for Slack.